While marking contest scripts, a volunteer grader meets an argument only a few lines long. It looks elegant, and she cannot decide whether it is clever or quietly wrong. The math-olympiad skill, in Anthropic's anthropics/claude-plugins-official repository, gives Claude a procedure for short proofs. First, extract the general lemma, meaning the broader statement that the short step is really relying on. Second, try 2×2 counterexamples against that general form. If the general form turns out to be false, the work is not finished: Claude must find what is special about this particular instance that makes the claim hold. The skill's verifier applies the same idea as pattern #40 to any step presented as a "one-line lemma", asking what special structure saves the instance when the general statement fails.